**A synced plugin's new version failed the scan. Do members lose the plugin?**

*We push plugin changes through a repository that syncs to our Claude Enterprise organization. The latest sync failed security scanning. I'd expect everyone to stay on the old version automatically. Is that guaranteed?*

It isn't guaranteed. When a new version of a repository-synced plugin fails skill and plugin security scanning, look at what the plugin says. If it says the previous version is still available, members keep using that version. If it doesn't, members don't have the plugin until one of three things happens: a version passes the scan, a version ends in a warning, or someone with the right permission allows a version past the scan.